A protein engineer at a small biotech already has an idea, though he cannot tell whether it is too safe or too wild. He would like to size it up before hunting for alternatives.

Phase 1 of the Intuition Pumps workflow, in the scientific-problem-selection skill of Anthropic's Bio-Research plugin, ends with a question for this. The skill has Claude ask the user to rate their current idea on two 1-5 scales. Likelihood of success runs from 1 (very risky) to 5 (highly feasible). Potential impact runs from 1 (incremental) to 5 (transformative). The engineer might give his idea a 5 for likelihood and a 2 for impact. In Phase 2, the skill has Claude use his Phase 1 responses to guide him through the relevant intuition pumps, which are the skill's systematic prompts for generating research ideas.